# Worked example: one request through a self-hosted Agent Proxy

A Claude Tag session in a self-hosted environment calls an issue tracker through a self-hosted Agent Proxy (public beta), which you run in your own network. The session sends this request over HTTPS:

```http
GET /issues?key=abc123 HTTP/1.1
Host: tracker.example.com
X-Api-Key: k-456
X-Debug: on
Cookie: sid=789
```

Before forwarding anything, the proxy sends Anthropic a check describing the request. Requests to the Anthropic API itself can skip their own check, but this host isn't the Anthropic API.

**With default settings**, the check includes the method, scheme, host, port, path, and content length, plus a random request ID, the proxy's supported features, and a credential for the session. It also carries `key=abc123`, the cookie, and the values of `X-Api-Key` and `X-Debug`, because the whole query string and every header the proxy doesn't remove are sent with their values. An API key outside `Authorization` is included.

**With `X-Debug` set for removal**, Anthropic receives that header's name only. The tracker no longer gets the header either, since removal also applies to the forwarded request.

**With `X-Api-Key` and the `key` query value set for redaction**, the check shows `redacted-by-agent-proxy` in their place. The tracker still receives `k-456` and `abc123`, and so does a request hook if you installed one on the proxy's machine. Redacting the query value is best effort.

Three variations change the outcome. A value placed in the path isn't redacted, because these settings don't apply to paths. They don't apply to GitHub traffic the proxy relays to Anthropic either. And if the host were one of Anthropic's own, the forwarded request would carry the real values to Anthropic or the provider serving the site.